**Worked example: mapping an event app's calls to Zoom classic scopes**

Suppose a team builds an app for an event with in-person visitors and a webinar that belongs to a user in a sub account. Each Zoom API call has to be matched to a classic OAuth scope, a named permission with its own API list. The matches below come from the classic scopes reference in the Zoom plugin for Claude (anthropics/knowledge-work-plugins).

*The front desk screen* shows who is expected and opens one invitation. Those calls are Get a list of visitors by location and Invitation details by invitationID, the two APIs under `visitor_management:read` ("View visitor management information").

*Staff check people in and correct mistakes.* Check in a visitor, Update an invitation and Delete an Invitation all belong to `visitor_management:write`.

*The app also invites new visitors.* Send an invitation is listed only under `visitor_management:write:admin`. The two write scopes carry the identical description, "Update visitor management information", so the team must compare the API lists to tell them apart.

*Remote attendees are enrolled in the webinar.* `webinar:master` ("View and manage sub account's user webinars") lists Perform batch registration along with adding, getting, listing and deleting registrants and updating a registrant's status. It also lists and updates registration questions, adds, lists and removes panelists (singly or all together), and afterwards supplies Get webinar absentees.

*A profile panel shows the organizer and their assistants.* `user_profile` ("View your profile information") includes Get a user and List user assistants. Its other three APIs are Get a user's token, Get user permissions and List user schedulers.

The resulting set has five scopes:

```
visitor_management:read
visitor_management:write
visitor_management:write:admin
webinar:master
user_profile
```